**Code review: model configuration and document loading in LlamaIndex**

A teammate is reproducing the Claude Cookbook recipe "Multi-document agents" (published March 2, 2024) in Python and submits this cell.

```python
from llama_index.core import Settings, SimpleDirectoryReader
from llama_index.llms.anthropic import Anthropic

llm = Anthropic(model="claude-opus-5-5")
Settings.llm = llm

city_docs = {}
city_docs["Toronto"] = SimpleDirectoryReader(
    input_files=["data/Toronto.txt"]
).load_data()
```

**Keep:** The LLM lines match the recipe. It uses Claude Opus 5.5 through the `Anthropic` class in `llama_index.llms.anthropic`, with the model ID `claude-opus-5-5`.

**Add an embedding model:** The recipe divides the work between two models. Claude is the LLM, and `HuggingFaceEmbedding` with `BAAI/bge-base-en-v1.5` supplies the embeddings.

**Finish the `Settings` block:** Three values are set on LlamaIndex's `Settings` object, namely `llm`, `embed_model` and `chunk_size`, the last being 512. The submission sets only one.

**Load all five cities:** The recipe pulls the Toronto, Seattle, Chicago, Boston and Houston pages from the Wikipedia API and saves each under `data/` as a `.txt` file named after its title. It reads them one file at a time into `city_docs`, and later builds one agent from each entry.

The revised cell follows.

```python
from llama_index.core import Settings, SimpleDirectoryReader
from llama_index.embeddings.huggingface import HuggingFaceEmbedding
from llama_index.llms.anthropic import Anthropic

llm = Anthropic(model="claude-opus-5-5")
embed_model = HuggingFaceEmbedding(model_name="BAAI/bge-base-en-v1.5")

Settings.llm = llm
Settings.embed_model = embed_model
Settings.chunk_size = 512

wiki_titles = ["Toronto", "Seattle", "Chicago", "Boston", "Houston"]
city_docs = {}
for wiki_title in wiki_titles:
    city_docs[wiki_title] = SimpleDirectoryReader(
        input_files=[f"data/{wiki_title}.txt"]
    ).load_data()
```